**Is the 10,000-memory cap shared across my workspace? If so, splitting stores wouldn't buy me anything.**

It isn't shared. In Claude Managed Agents (memory stores are in beta), the 10,000-memory limit is counted separately for each store, so splitting does help. The recommended layout replaces one large general-purpose store with smaller purpose-built ones: a store for each user, a store for shared domain knowledge, and a store for project-specific context.

Take a travel-planning agent. Each customer's preferences get their own store, destination reference notes sit in a shared store, and the context for a particular event sits in a project store. Scoping them this way lowers the chance that any single store fills up and begins rejecting new memories.